Loop code around Claude's tool calls needs a signal for continuing and a signal for exiting. Continue, by sending a request with the tool's result, when the response says `tool_use`. Exit when it says `end_turn`. Keep in mind that values other than these two exist. Both signals are read from the `stop_reason` field of the Claude Messages API response; in a one-tool weather example with `claude-opus-5-6`, the first response has `"stop_reason": "tool_use"` and the second has `"stop_reason": "end_turn"`.